**Q: I assumed the security check on uploaded Claude skills was just approve or reject. Is that how it works?**

There are three outcomes, not two. With skill and plugin scanning on a Claude Enterprise plan, Claude reviews the contents of a third-party skill or plugin that someone has uploaded or edited, looks for signs of malicious behavior, and returns pass, warn, or fail. Pass means nothing concerning was found. Warn means Claude couldn't fully verify the item, so it stays usable behind a caution banner. Fail means malicious content was detected, and the item is blocked unless someone with the right permission in your organization allows it.